**I'm new to this API. What exactly goes in the URL when I test a telemetry destination on the Claude API, and do I need the version header?**

The path is `/v1/organizations/telemetry_destinations/{destination_id}/test`, called with POST. Its one path parameter, `destination_id`, is a string holding the ID of the destination you want to test. These IDs start with `tdst_`, so if the value you have doesn't begin with that prefix, it isn't a telemetry destination ID.

The `anthropic-version` header is an optional string on this endpoint. You may still send it, for example as `anthropic-version: 2026-10-21`.